**Making a mocked MCP tool respond to its input or fail**

A mocked MCP tool in a Claude Code plugin eval (`claude plugin eval`, v2.1.269 or later) can vary its reply per call. To repeat a value Claude sent, write `{{input.<field>}}` in the mock file's body. To return a JSON fixture kept next to the mock and chosen by an input value, write `{{file:fixtures/{input.<field>}.json}}`. To simulate a failing tool, so the body reaches Claude as a tool error, set `error: true` in the frontmatter. This body returns the fixture matching the call's `id`:

```markdown
{{file:fixtures/{input.id}.json}}
```